**Briefing: the Sanity plugin in the Claude plugin marketplace**

The Claude plugin marketplace on claude.com carries a plugin named Sanity, at the address claude.com/marketplace/plugins/sanity. The plugin is an integration with Sanity, a content platform. Its marketplace listing opens the description with the words "Sanity content platform integration with MCP server, agent skills, and slash commands."

Three components come together in this one package. The first is an MCP server, the second is a set of agent skills, and the third is a set of slash commands. Installing the Sanity plugin therefore brings in all three kinds of component, not an MCP server alone.

According to the listing, the plugin serves four areas of work on the Sanity platform:

- **Content.** It is used both to query content and to author it.
- **Queries.** It is used to build GROQ queries and to optimize them.
- **Schemas.** It is used for schema design.
- **Visual Editing.** It is used to set up Visual Editing.

Alongside this description, the marketplace page offers an install option and a "View source" link to the plugin's source. The page showed a count of 2,165 installs.